A mistyped agent ID makes a lookup in Claude Managed Agents (beta) fail, and the person at the terminal often wants one readable line explaining why. Anthropic's `ant` CLI shapes errors the same way it shapes successful output with `--transform`: name a path into the response and get that field back.

```sh
ant beta:agents retrieve --agent-id bogus --transform-error error.message -r
```

The flag doing the extraction is `--transform-error`, here pointed at `error.message`. The method, URL and status still appear on stderr, and so does the message as of `ant` 2.17.0 (stdout before that).